**What an MCP tunnel proxy must be told, and what it assumes**

During a graceful shutdown, the proxy of a Claude Platform MCP tunnel (research preview) gives in-flight requests `30s` unless `shutdown_timeout` says otherwise. Logging runs at `info` verbosity until `log_level` is switched to `debug`, `warn` or `error`. Other settings have no default and must be provided: the listening address and port go in `listen_addr`, the server certificate path in `tls.cert_file`, the private key path in `tls.key_file`, and the mapping from hostnames or subdomains to upstream URLs in `routes`.